Preparing a download report for Claude splits into work for your application and work for the API. Your share, when running the browser use tool (`browser_toolset_20260801`) on the Claude API, is to distrust the server-supplied address. Redirects often leave signed query-string credentials on it, so remove unwanted parameters and sanitize it before it reaches Claude's context or becomes part of a filesystem path. The API's share is adding surrounding double quotes and escaping embedded double quotes and backslashes. Do not do that step yourself for the `url`, `path` or `error` fields of download entries in `browser_state.state_changes`.